A gym membership bot builds its tool list with a loop that marks every entry for loading later. The loop catches the search entry too, along with `check_class_schedule`, which members need constantly.

Two rules for the Claude API's tool search tool (Claude 4.5 and later models) apply. First, `defer_loading: true` must never be set on the tool search tool itself. Second, the 3–5 most frequently used tools should stay non-deferred, so that Claude can call them without a search. In Python, the loop becomes selective:

```python
always_loaded = {"check_class_schedule", "book_class", "get_membership"}

tools = [{"type": "tool_search_tool_regex_20251119", "name": "tool_search_tool_regex"}]
for tool in gym_tools:  # the app's own tool definitions
    if tool["name"] in always_loaded:
        tools.append(tool)
    else:
        tools.append({**tool, "defer_loading": True})
```

The three everyday tools load into context immediately, and the others load when Claude discovers them.